`npm install` and `npm start` are the two commands that run Resume Generator, the Claude Agent SDK demo in the anthropics/claude-agent-sdk-demos repository. The first installs the dependencies. The second launches the demo and takes the name of the person to research as its argument:

```bash
npm install
npm start "Person Name"
```

Replace `Person Name` with the name of the person whose resume should be generated.